**Q: Since Claude Opus 5.6 and Claude Sonnet 5.6 share a system card, I figure the Claude Opus 5 card also covers Claude Sonnet 5. Correct?**

That pairing applies to the 5.6 models, but version 5 is organized differently. Claude Opus 5 and Claude Sonnet 5 were given individual system cards, meaning each has its own detailed documentation. The Claude Opus 5 System Card is at https://www.anthropic.com/claude-opus-5-system-card, and the Claude Sonnet 5 System Card is at https://www.anthropic.com/claude-sonnet-5-system-card. To read about Claude Sonnet 5, use the second link. Both appear as distinct entries on the Model cards page of the Claude Platform documentation.